**RAG and Agentic Search (course module)**

"RAG and Agentic Search" is a module in the Claude Academy course "Building with the Claude API". RAG stands for Retrieval Augmented Generation. The module has seven lessons: Introducing Retrieval Augmented Generation, Text chunking strategies, Text embeddings, The full RAG flow, Implementing the RAG flow, BM25 lexical search, and A Multi-Index RAG pipeline. In the course order it follows "Tool use with Claude" and precedes "Features of Claude".